**I stepped away from a long Claude Code conversation and came back to find it summarized. I never ran `/compact`. What happened, and can I stop it?**

That sounds like idle compaction. When a long conversation is on the one-hour TTL, meaning a prompt cache lifetime of one hour, and you leave it idle, Claude Code can compact it on its own. Compaction replaces the message history with a summary.

To turn this behavior off, set `idleCompaction` to `false`:

```json
{
  "idleCompaction": false
}
```

The setting requires Claude Code v2.1.290 or later, so update first if you're on an older version.